Midway through a seasonal promotion, a growth marketer at a luggage brand wants to check how his ads are doing, move more money to one campaign, and stop another for a few days. He would prefer to do all of it by asking in plain language.

The AdWhispr Ads plugin for Claude covers this ongoing management as well as launching. It lets users read performance, adjust budgets, and pause or resume campaigns conversationally, which means through ordinary chat with Claude. The user's own Meta, Google, or TikTok ad account is connected once via OAuth. The marketer could then ask how the account is performing, ask for a budget change, pause a campaign, and resume it later. The plugin's tools include `get_account_performance`, `list_campaigns`, and `pause_campaign`.